**Following one OAuth app from creation to revocation**

To reconstruct the history of a single OAuth app from the Claude Compliance API, collect records from `GET /v1/compliance/activities` and match them on the app's tagged ID, which is required in `oauth_app_id` on each lifecycle event. The app's creation shows up as `platform_oauth_app_created`. Later changes to it show up as `platform_oauth_app_updated`, and its revocation shows up as `platform_oauth_app_revoked`.